**Q: My channel's environment picker in Claude Tag says "Organization default," so it must be running on our org's default environment. Correct?**

Not necessarily. In Claude Tag, **Organization default** is what the picker displays whenever no environment has been chosen on that scope (a channel, a workspace, or the organization-wide **Slack** page). The label doesn't tell you where sessions end up. Before Claude falls back to the organization's default environment, it looks at channel rules matching the channel's name, the workspace's **Environment** setting, and the **Slack** page's setting, and a choice in any of those can apply to your channel. Review those places to learn which environment the channel's sessions really use.